A museum's collections developer, Tobias, tried to improve his catalogue search by sending the results to Claude with a sprawling request to summarize each entry, comment on quality and suggest an order. His code only needed the order.

He is building LLM-based re-ranking, in which Claude reorders search results by relevance to a question. The Claude Academy course "Claude with Amazon Bedrock" designs the prompt for this step to be clear and specific. It has three parts: the user's question, all the documents that seem relevant, and one simple task, which is to return the most relevant documents in order of decreasing relevance.

Tobias removes the summary and commentary requests. His prompt now holds the curator's question, every candidate entry from the merged vector and BM25 results, and that single ordering instruction.